Two freelance translators are building a small terminology helper together. One already has working access to the Claude API, and the other asks her to send over the string that makes it work. Later, when a request fails, she drafts a support ticket and considers pasting the same string in so that Anthropic can look into it.

Both moves are mistakes. That string is her Claude API key, and it deserves the same secrecy as a personal password. Her colleague should obtain his own key, as should anyone else who needs Claude API access. The key also stays out of public discussions, emails and support tickets, and that rule holds even when the other party is Anthropic. Her ticket can describe the failure without containing the key.